**Q: Who is the Clarity AI plugin for Claude meant for?**

Clarity AI's marketplace listing names three groups, calling the plugin "ideal for ESG analysts, portfolio managers, and compliance teams preparing for the regulatory transition before final rules are published." The transition in question is the move to SFDR 2.0, the framework that the European Commission proposed in November 2025. The plugin simulates how investment funds may be classified under that proposal. A portfolio manager, for example, could search for a fund by name, ISIN or CUSIP from Claude and see its simulated Article classification while the framework is still a proposal. The description of the intended audience is Clarity AI's own claim.